Most goals depend on work scattered over several locations, such as apps, Claude chats and projects, and websites or services reached through a browser. An update in one of them often calls for action in a different one. Claude Duet is the proactive agent that can link the two, and a single thread lets its user keep track while away from the desk. Anyone relying on it this way should connect the apps they use and look over which projects and sessions are accessible to Claude Duet.